**Does the reason a turn paused affect what I can do when the resuming request gets refused? We use server-side fallback.**

Yes, in one case. Start from the general rule for Resumable Messages (beta on the Claude API, header `resumption-2026-10-08`): server-side fallback doesn't kick in on a request that resumes a paused turn. If Claude refuses that request, no fallback model steps in, and your client starts the turn again.

The exception is a turn that paused at `pause_turn`. There you might be able to retry on another model instead of starting over. It isn't guaranteed, so read `stop_details.resumption`: a type of `available_on_other_model` gives you a token to send in `resumption.token` within 5 minutes, with `fallbacks` left out of that retry.